**Q: What happens if the first code search comes back with nothing useful? How long does Claude keep trying under the anthropics/healthcare procedure-coding skill?**

It gets one more try. The procedure-coding skill, which assigns CPT and HCPCS Level II procedure codes from clinical notes, says that one or two searches per item is sufficient. If the right code is missing from the first results, Claude is told to refine the query once, using more specific wording from the note. After that second search it either commits to a code or moves on to the next billable service. The skill states the limit directly: "Do not loop on the same item."